**With the prefix `https://mcp.example.com/team` in `urls`, would `https://mcp.example.com/team-b` match? Setting up workload authorization grants on self-hosted Claude Managed Agents.**

It wouldn't. The `urls` field of an `agent_identity.wag.authorization_servers` entry holds the URL prefixes of the MCP servers that the OAuth authorization server protects, and a prefix matches whole path segments. `team-b` is a different segment from `team`, while `https://mcp.example.com/team/search` does match. The scheme, host, and port must be the same too, so `https://mcp.example.com:8443/team` falls outside your prefix. A prefix with no path, such as `https://mcp.example.com`, covers every path on that scheme, host, and port.